Freight brokers use a spreadsheet add-on that fills a single cell with a shipping cost. To keep things quick, it calls Claude Opus 5.6 at `low` effort and asks for the figure with no explanation. A few cells turn out wrong when someone checks them by hand.

When asked for only a number at `low` or `medium` effort, Claude Opus 5.6 occasionally skips steps and miscalculates. An application that relies on such answers can add this text to its system prompt:

```text
Before you give a number, work the calculation out step by step, in your thinking or with a tool, even when the user asks for the number only.
```

The steps happen in the model's thinking or in a tool, so the add-on can keep asking for a bare figure. In Anthropic's testing, the text significantly reduced errors with a very small increase in output tokens.